**Q: Something's off in my Zoom Video SDK web session and I can't tell who has video on or which mic is live. Is there a quick way to dump all that?**

The Zoom plugin for Claude suggests two checks. For participants, `client.getAllUser()` returns each user's `userId`, `displayName`, `bVideoOn`, `muted` and `audio`:

```javascript
const users = client.getAllUser();
console.table(users.map(u => ({
  userId: u.userId,
  name: u.displayName,
  videoOn: u.bVideoOn,
  muted: u.muted,
  audio: u.audio
})));
```

For devices and quality, query the media stream returned by `client.getMediaStream()`:

```javascript
console.log('Active camera:', stream.getActiveCamera());
console.log('Active mic:', stream.getActiveMicrophone());
console.log('Capturing video:', stream.isCapturingVideo());
console.log('Audio muted:', stream.isAudioMuted());
console.log('HD supported:', stream.isSupportHDVideo());
console.log('Max quality:', stream.getVideoMaxQuality());
```

The first shows the state of every participant, and the second reports active devices, capture and mute state, HD support and maximum quality.